**I measured how quickly I could scale up on one Claude model. Safe to reuse those figures for a different model, or again next quarter?**

Neither is safe. What you measured reflects the Claude API's ramp limit, which caps how fast your organization's token usage on a model can grow. Two values shape it: the step, which is how far above your recent per-minute peak you can go each minute, and the starting amount, which is the floor the limit never drops below. Both vary by model, and both can change. Treat your measurement as a snapshot of one model at one time. For current numbers, read the error message on a ramp limit 429, which usually states the current ramp limit, the step, and your rate limit.